Every 5 minutes is the default pace at which the Accounting Email Listener, the Python Gmail labeler in the email-agent demo of the anthropics/claude-agent-sdk-demos repository, looks for new accounting emails while running continuously. To stretch the gap to 10 minutes, open `accounting_email_listener.py` and write the call as `listener.run_continuous(check_interval_minutes=10)`. The number of minutes between checks is whatever value is passed to the `check_interval_minutes` argument.